Turning on 30-day retention for a workspace reaches beyond the iOS or macOS app that prompted it, because Developer API key requests in that workspace fall under the setting as well. An organization may need the change when its App Attest app, which calls the Claude API from the device, receives 400 errors from Covered Models like Claude Fable 5.2 or Claude Opus 5.6. A Developer API key that still works with those models doesn't rule out the cause, which is legacy zero data retention (Legacy ZDR).